Priya runs marketing for a small online furniture shop. She has a dashboard full of heatmaps and visitor behavior numbers from Microsoft Clarity, and she wants to add something to Claude that is built specifically for reading that kind of data.

The Claude marketplace on claude.com lists a plugin for this purpose, called Clarity Insights Skills - Automations.app. Its listing describes it as a bundle of 17 advanced Agent Skills for Microsoft Clarity (MSFT) insights. The skills shown on the listing each handle a specific kind of Clarity analysis, such as conversion maps or the limits of data exports. Priya can get the bundle from the plugin's page at claude.com/marketplace/plugins/clarity-insights-skills-automations-app, where the listing has an "Add to Claude" button.